**Where can I see what the MCP Apps people are working on right now?**

Look at GitHub. The MCP Apps Working Group, which maintains the official extension for interactive user interfaces over the Model Context Protocol, tracks its live work in the `modelcontextprotocol/ext-apps` repository, in two places:

- Issue tracker: https://github.com/modelcontextprotocol/ext-apps/issues
- Pull requests: https://github.com/modelcontextprotocol/ext-apps/pulls

The group's charter also has a table of work items, but that table names only the headline workstreams with their status and champions. For the current state of a specific piece of work, the ext-apps issues and pull requests are the record to check.